Writing a case brief counts as preparation for being cold-called in class, according to a skill in Anthropic's claude-for-legal Law Student plugin. On that reasoning, a student who comes to prepare for a case they have not yet briefed should be offered `/law-student:case-brief` first. The instruction to make that offer, ahead of the prep itself, is given to Claude by the `cold-call-prep` skill.